Two identical pizzas arrived for one order. The restaurant's ordering assistant is a Claude agent that fires kitchen tickets through a function in the shop's C# backend. The ticket printed, the network dropped before the backend reported success, and the new recovery code printed it again.

That function is a custom tool in Claude Managed Agents (beta): the agent emits a `BetaManagedAgentsAgentCustomToolUseEvent`, the client runs the work, and the client sends back a `BetaManagedAgentsUserCustomToolResultEventParams`. The rule for clients is never to start a call twice. In the session's event history, a call whose result failed to send looks just like one that never ran, so "still waiting" isn't enough reason to run it after a reconnect.

The backend needs its own lasting record: `call.ID` stored before the tool starts, and the output stored before it is sent. For a stored call, it resends the output or sends an error result saying that the outcome is unknown.